Numbers are not the problem for an R&D director who has code activity in one tool and tickets in two others. Her difficulty is that the metrics do not explain why they look the way they do. Graph, the developer productivity product from LaunchNotes, is built for that gap. It combines data from three systems, GitHub, Jira, and Linear, with analysis by Claude, which LaunchNotes runs in Amazon Bedrock. The stated purpose is to help R&D teams understand the context behind their development metrics. Anthropic's LaunchNotes case study describes the result as turning engineering data into actionable insights, so the director would get Claude's analysis on top of the combined records from those three tools.